The initiating-coverage skill in Anthropic's anthropics/financial-services repository defines the output of its Task 2 (Financial Modeling) as an Excel financial model in .xlsx format. That workbook has six essential tabs, listed in this order: Revenue Model, Income Statement, Cash Flow Statement, Balance Sheet, Scenarios and DCF Inputs. DCF stands for discounted cash flow.